**Cover memo: how to read the attached Claude API cost shortlist**

To the budget owner,

The attachment lists the levers (changes that reduce Claude API spend) we think are worth testing. Four points affect how to read it.

The rows are sorted by savings ceiling, the most each lever could save, and every figure shows the usage evidence behind it. The sort order is not our schedule. We will apply free wins such as prompt caching before tradeoffs such as effort or model choice, even where a tradeoff row sits higher.

The figures have been adjusted for overlap. We first sized every lever as though it were the only one, ranked them on those sizes, and then subtracted from each whatever the levers above it had already claimed. Because of that step, the column cannot total more than the bill.

The effort and model row shows a range. We built it by applying the tradeoff curves that Anthropic publishes on its Cost Optimization page to our largest concentrations of spend. A single number would be misleading, because the quality we would give up stays unknown until the eval runs. We will apply that change only with your explicit acceptance.

The list is short on purpose, and a line marks where it stops. Validation runs cost real API money, so we excluded levers whose ceiling is a small fraction of the bill or would not repay those runs and the engineering effort. Most levers fall under that line on any workload. For our smaller internal tool, all of them did, and our finding there is that nothing is worth changing.